A support team lead named Aisha keeps reusable reply outlines, such as "refund apology" and "outage update", on an internal Model Context Protocol (MCP) server. She adds new ones every week and currently emails colleagues when the collection changes.

These outlines are prompt templates, and the server announces them through the `prompts` field of `ServerCapabilities`, the object in the MCP 2026-07-28 schema that describes what a server supports. The field is present if the server offers any prompt templates. Baseline support is an empty object:

```json
{
  "prompts": {}
}
```

Because Aisha's collection changes often, the optional boolean `listChanged` matters. It states whether the server supports notifications for changes to the prompt list. Once her developer has made the server send those notifications, the declaration becomes:

```json
{
  "prompts": {
    "listChanged": true
  }
}
```